A saved conversation should be accurate no matter how the agent exited. With async tools on the Claude Messages API, an abrupt stop can leave finished outcomes undelivered and slow jobs still marked `running`. Anthropic's example Python loop writes the undelivered final results into `messages`, halts every job in progress, and records a `failed` result for each of those calls. The cleanup must also happen when a request fails or a wait raises an error, so it lives in the loop's `finally` block.